**Worked example: a month of spreadsheet analysis with Claude code execution**

A team sends analysis jobs to Claude through the Messages Batches API, and each job includes the code execution tool, Anthropic's sandboxed container for running commands and processing files. Batch requests accept this tool and price its calls exactly as regular Messages API requests do. The jobs include neither `web_search_20260209` nor `web_fetch_20260209` nor later versions, so execution time is billed, separately from tokens and with a 5-minute minimum.

Suppose the organization's execution time across all containers totals 2,000 hours for the month.

- Free monthly allowance per organization: 1,550 hours
- Hours above the allowance: 2,000 − 1,550 = 450
- Rate: $0.05 USD per hour, per container
- Execution charge: 450 × $0.05 = $22.50, in addition to token costs

Some of that time can come from jobs where Claude ran no code. A request that includes files has them preloaded onto the container, so its execution time is billed whether or not the tool gets called.

Each response reports tool use in its `usage` object:

```json
{
  "usage": {
    "input_tokens": 105,
    "output_tokens": 239,
    "server_tool_use": {
      "code_execution_requests": 1
    }
  }
}
```

Here `code_execution_requests` sits under `server_tool_use`, beside the two token counts.

For interactive follow-up in the regular Messages API, an analyst can continue from files written by an earlier call. In the Python SDK, passing `container=response1.container.id` to `client.messages.create`, where `response1` is the earlier response, reuses that container even if `messages` holds only the new question.